**We switched our Claude API chat UI to streaming and the refusal handling stopped firing. Our handler only reads text chunks. What are we missing?**

You're missing the `message_delta` event. In a streamed Claude Messages API response, the refusal signal is carried in that event's `delta`, which holds both `stop_reason` and `stop_details`. A handler that looks only at text never sees either field.

Listen for `message_delta`, and check whether `stop_reason` inside its `delta` equals `"refusal"`. The `stop_details` next to it gives you `category` for your code and `explanation` for display. Because a refusal can arrive partway through, some text may already be on screen by then. That text is incomplete, so discard it.